**The first object landed in my bucket. Can I switch production traffic over now?**

*I just saw a new object under `slab/` after enabling Enterprise Frontier Safeguards on our Claude Platform workspace. That's the green light, I think?*

Not quite yet. With Enterprise Frontier Safeguards (EFS, in beta), wait 10 minutes before you send real traffic. The clock starts when the first new object appears under `slab/` or `safeguards-data/slab/` in the bucket selected under **Sealed Safety Data storage**, the setting for where encrypted prompts, responses and model reasoning go.

Until those 10 minutes pass, send only test requests with no sensitive data. Before a bucket selection takes effect, Sealed Safety Data might go to Anthropic-managed storage, even from a new workspace.